**Q: Where does the "about 1,200 tokens per image" figure for Claude come from? I want to sanity-check it before resizing our product catalog shots.**

It follows from how Claude tokenizes vision input: by pixel area, at roughly one token per 28×28 patch. A 1280×720 image has 921,600 pixels and a patch has 784, which gives about 1,176 tokens, so that size caps an image near 1,200. Cost scales with resolution rather than information content, meaning a simple picture at full resolution wastes tokens, and PDFs follow the same logic. Downscale before sending, to whatever the task needs, with 1280×720 as a safe default. This is the current formula, so verify it against the Vision docs before building estimates on it.